**Q: I'm new to administering Claude Enterprise. Which kind of key do I need before my script can delete plugins?**

You need an Admin API key that carries the `write:plugins` scope. That is the credential accepted by the Plugins API's Delete Plugin endpoint, `DELETE /v1/organizations/plugins/{plugin_id}`, so check both parts: the key is an Admin API key, and `write:plugins` is among its scopes. Send it as a bearer token:

```bash
-H "Authorization: Bearer $ANTHROPIC_API_KEY"
```

The organization has to qualify as well. The Plugins API serves Claude Enterprise organizations only, and it is not available to Claude Platform (Claude Console) organizations or to organizations with HIPAA readiness enabled.